Version 13.0.0 of the Anthropic C# SDK is the first release to use Claude API version `2026-10-21`. An API version applies to every request sent to the Claude API, and this SDK uses the one that was current when its major version was released. Releases of the `Anthropic` NuGet package before 13.0.0 don't use `2026-10-21`.